# Where a protocol begins: the Clinical Trial Initialization Skill

Anthropic's `anthropics/healthcare` repository on GitHub contains a Claude Code skill called clinical-trial-protocol, which drafts preliminary clinical trial protocols for medical devices or drugs. Its opening stage, written in `references/00-initialize-intervention.md`, is the Clinical Trial Initialization Skill. An intervention is the device or drug that the trial will study. The initialization stage gathers information about that intervention and creates the metadata file on which every subsequent step relies.

Four jobs make up the stage. It collects the essential facts about the intervention from the user. It creates a unique intervention identifier for file management. It writes the intervention metadata to a JSON waypoint file, a saved file that later steps read from. Finally, it confirms readiness to begin protocol development.

The first thing Claude is instructed to establish is the kind of intervention, using this prompt:

```
Is this a clinical trial protocol for:
1. Medical Device
2. Drug/Pharmaceutical

Please select (1 or 2):
```

Some users open with far more than a short request. When the initial prompt holds substantial documentation, the skill has Claude capture it as "initial_context" and preserve it in the waypoint file, so that it can inform protocol development later. Material that qualifies includes technical specifications or an investigator's brochure, preclinical or Phase 1/2 results, competitive analysis or market research, technical architecture descriptions or chemistry data, engineering design documents or a manufacturing process, and clinical rationale or preliminary efficacy/safety evidence.

The protocols that the overall skill generates are preliminary and do not constitute official FDA or IRB determination or approval.